**We just switched Claude Desktop to refuse unsandboxed SSH hosts. What will people see, and do their open sessions get killed?**

Open sessions keep going until their next start. With `sshHostSandboxUnavailable` set to `refuse`, Claude Code on the SSH host checks the sandbox each time it starts for a session, and it exits if the sandbox isn't available. The session in Claude Desktop then shows the card "A required sandbox isn't available".

A start covers more than a brand-new session. A resumed session, a scheduled run, and a side chat each count as one. Someone working on a host without a usable sandbox can therefore continue in a running session and then meet the card when they resume it later or open a side chat.